# Code review: a streaming chat loop on message threads

The change under review adds message threads to a chat service on the Claude API. This Messages API beta (header `message-threads-2026-08-12`) stores the conversation from a create request, so continue requests send only new messages. The author's logic, in pseudocode:

```
create:   system (1 breakpoint), tools (1 breakpoint),
          top-level cache_control, fallbacks
continue: new messages, with 2 blocks marked cache_control
on message_start: send the next queued message as a continue
after many turns: swap old turns for a summary in a continue
```

**The continue fires too soon.** `message_start` delivers the response `id`, but continuing from it before `message_stop` can return a 404. Store the `id` and release the queue at `message_stop`.

**`fallbacks` disappears after the first request.** On the Claude API, a thread sends that field always or never. Dropping it here returns a 400 `thread_fingerprint_mismatch`. A different value on a later request is fine.

**The top-level `cache_control` disappears too.** It is a fixed field, and caching each turn means repeating it on every request. The API applies it to the last cacheable block in that request's `messages`.

**Fixing that exceeds the breakpoint limit.** The `system` and `tools` breakpoints from the create request count again on each continue, and the top-level one counts as well. Three plus the two marked blocks makes five, while a request with `thread` allows 4. The API would return a 400 `thread_unsupported_request`, so mark one block at most.

**The summary step can't work.** Threads are append-only, so earlier turns stay as they are. Have the service write the summary, then send it as an ordinary message in a new create request that includes `system` and `tools`.